**Quieter launches and a clearer memory warning**

Sam, a freelance web developer, has two small annoyances with Claude Code. A notice about connected servers needing sign-in greets him at every launch, and a warning that his notes file was cut short never told him what was lost.

Claude Code 2.1.268 (September 10, 2026) addressed both. The "N MCP servers need authentication" startup notice, which concerns MCP servers awaiting authentication, began announcing each server once instead of at every launch. A quiet launch afterwards therefore does not prove that a server is authenticated, so Sam should act when a server is first announced.

The MEMORY.md truncation warning, shown when that file is cut, was improved to say how many lines were cut and where the cut starts. Sam can use those two details to find the affected part of MEMORY.md.